# Which fact should a Claude Approvals condition test?

Conditions in `.claude/approvals.yml` can read facts, which are values that come from the pull request or its repository. Choose by the question you're asking.

| You want to know | Use | Example |
| :- | :- | :- |
| How many files the whole pull request changes, adds, or removes | `pr/files_changed`, `pr/files_added`, `pr/files_removed` | `"pr/files_changed > 50"` |
| The same counts among files this rule's `paths` match | `rule/files_changed`, `rule/files_added`, `rule/files_removed` | `"rule/files_changed = pr/files_changed"` |
| How many lines changed overall | `pr/diff_lines` | `"pr/diff_lines <= 20"` |
| Who wrote, pushed, or opened | `pr/authors` | `"ALL pr/authors = bot:dependabot"` |
| Who opened it | `pr/opened_by` | `"pr/opened_by = acme/release"` |
| Who approved the current diff | `pr/approved_by` | `"ANY pr/approved_by = acme/security"` |
| Which branch it targets | `pr/base` | `"pr/base = 'release/**'"` |
| How visible the repository is | `settings/repo_visibility` | `"settings/repo_visibility = public"` |

Several of these carry caveats. A single binary file, an image for instance, can lift `pr/diff_lines` past whatever limit you chose. `pr/authors` covers accounts that wrote or pushed a commit together with the opener, whereas `pr/opened_by` is one account. Once someone else pushes to a bot's pull request, an override (an alternative verdict under a condition) on `pr/opened_by = bot:dependabot` no longer lowers what the rule asks for.

`pr/approved_by` includes only accounts with write access, and it leaves out authors and Claude. A bot counts there only if the people list on the right of the condition includes it. The fact also takes `= empty` and `!= empty`, with no `ANY` or `ALL`. Visibility is one of `public`, `internal`, or `private`.